**Q: Is it true that the Frontend Design plugin deliberately steers away from purple gradients?**

Yes, that is right, and it is one of several patterns on the list. The Claude marketplace listing for the Frontend Design plugin says it "intentionally avoids common patterns like generic system fonts, predictable purple gradients, and cookie-cutter components." The avoidance is described as a deliberate choice. Note that the objection is to predictable purple gradients specifically and not to gradients in general: the same listing names gradients, along with textures and layered effects, as ways the Frontend Design plugin creates visual depth.